# Questions and answers: Haiku 4.5, plan mode and Skills in Claude Code, October 2025

**When did Haiku 4.5 become selectable in Claude Code?**
Version 2.0.17 (October 15, 2025) put Haiku 4.5 in the model selector. Version 2.0.21 (October 18, 2025) then added it as a model option for Pro users.

**Did Haiku 4.5 do both the planning and the execution?**
It did not, by default. In 2.0.17, choosing Haiku 4.5 meant that Sonnet was used automatically in plan mode while Haiku handled execution, an arrangement named SonnetPlan.

**Did every platform receive the new model?**
The third-party platforms Bedrock and Vertex were not upgraded automatically when 2.0.17 shipped. Their users could upgrade by hand by setting the `ANTHROPIC_DEFAULT_HAIKU_MODEL` environment variable.

**What else ran on Haiku?**
The Explore subagent did. Introduced in the same 2.0.17 release, this helper agent was powered by Haiku and had the job of searching a codebase efficiently so that context was saved.

**Why did plan mode start to involve more questions?**
Claude Code 2.0.21 added an interactive question tool, and it changed plan mode so that Claude asked the user questions more often. That version also began supporting the `structuredContent` field in tool responses from MCP servers.

**Where do Skills fit in this sequence?**
Claude Code added support for Claude Skills in version 2.0.20, dated October 16, 2025. That places Skills one day after Haiku 4.5 and the Explore subagent, and one version number before the interactive question tool.